**Claude Code mod test: how do I assert that a promise rejects?**

Put `.rejects` directly after `expect(...)`, follow it with the assertion, and `await` the whole line. Its counterpart, `.resolves`, goes in the same position and checks the value that a promise resolves with. Both belong to the `expect` function in `claude-code/testing`, the test kit that mod tests import and that `claude plugin test` runs.

```typescript
// The promise should reject
await expect(promise).rejects.toThrow()

// The promise should resolve to 'ok'
await expect(promise).resolves.toBe('ok')
```

Two details matter. You pass the promise itself to `expect`, and the `await` goes at the start of the line, in front of `expect`. The test body is an `async` function, as in `async ($, on) => { ... }`, so `await` is available there.